**Q: The campaign spreadsheet Claude made is solid, but I want more visuals and a way to filter. Can it add those?**

Yes, as a follow-up request in the same conversation. Claude can enhance a spreadsheet that it created with data visualizations, such as heat maps that show patterns and charts that show larger trends, and with dropdown menus for filtering. For example:

```
Enhance the spreadsheet by adding data visualizations (heat maps to show patterns, charts for larger trends) and dropdown menus for easy filtering.
```

Download and open the Excel file before requesting such changes, because the chat preview shows only the basic table structure and may omit formatting that is already there.